One line in Claude's published login configuration made a developer at a bus-charter company abandon a half-built feature. The plan was to submit login parameters from the server ahead of time and hand the browser a reference, and this looked like a refusal:

```
"request_uri_parameter_supported": false
```

The feature can be revived. In the discovery document for signing in with Claude (beta), that field is `false` because `auth.claude.com` doesn't fetch an authorization request from a URL that the app hosts. It says nothing against pushed authorization requests, which still work.

The charter company's server sends its parameters in the body of a request to `https://auth.claude.com/v1/oauth/par`, receives a `request_uri`, and places it in the authorization URL. What it can't do is point `auth.claude.com` at a request stored on the company's own site.